**Generator-written paths that trigger an "Important" review finding**

Edits to certain generator-written code count as an "Important" finding in reviews of the Anthropic SDK for PHP. The repository-specific rules in `REVIEW.md` of anthropics/anthropic-sdk-php name one directory and one file for this treatment. The directory is `src/Core/Conversion/`, and the file is `src/Core/Concerns/SdkModel.php`. Any change to them gets reported, since both are produced by the generator.